A Java developer at a bookbinding-supplies shop is writing a program that hooks the shop's Amazon S3 bucket up to its Claude order assistant. Her own login is an ordinary one, and she wonders whose credential the program should carry.

The program will call the Admin API to set up customer-owned storage, a part of the Enterprise Frontier Safeguards (EFS) beta that keeps a workspace's Sealed Safety Data in a bucket in your own cloud account. Every one of these requests uses an access token with the `org:admin` scope, and the account behind the token must have the admin role. She therefore needs a token that belongs to an admin account, placed in `ANTHROPIC_AUTH_TOKEN`:

```bash
export ANTHROPIC_AUTH_TOKEN="<org:admin access token>"
unset ANTHROPIC_API_KEY
```

The second line matters because the Java SDK sends the API key when both variables are set.